Pricing, the Anthropic page that lists per-model Claude API prices, supplies every rate used in a `/claude-api cost-optimize` estimate. The workflow, which lowers cost per completed task, fetches this page in its first step, before sizing anything, and never substitutes remembered rates. The report it produces lists the pages fetched with their dates, which shows a reader when the prices behind an estimate were retrieved.